Codebases differ, so an eval (example inputs, a way to run them and grading) is shaped to the project that holds the Claude app. One team may be best served by a command-line tool and another by a pytest suite, while the usual choice is a plain Python script. Whichever form it takes, the piece that runs the app on each input is the runner. `/claude-api build-eval`, from the `claude-api` skill, requires no particular framework for it.